To govern who can sign in and what they can use, a firm's IT team has several tools: SAML-based single sign-on (SSO), user provisioning through SCIM, access controls assigned by role, and plugin marketplaces that administrators manage. Anthropic's CIO FAQ in the Claude for legal adoption roadmap says these apply to Claude.ai and to Claude Cowork, and that they are included with Enterprise plans.